**I already run keyword giveaways on a few social networks. What does the `comment-to-dm` part of the Chatamatic plugin cover, and does it only react to comments?**

It covers more than comments. The `comment-to-dm` component of the Chatamatic plugin for Claude is described as a way to set up two kinds of campaign with Chatamatic: comment-to-DM campaigns and keyword DM campaigns. The trigger is someone commenting, DMing or messaging a keyword. The platforms named in its description are Instagram, Facebook, WhatsApp, Threads and LinkedIn. As an example of the kind of prompt that invites people to use a keyword, the description offers "Comment GUIDE and I'll send you…", in which GUIDE is the keyword.